Appointment confirmations from a dog-grooming chain's booking agent are arriving late, and a few never arrive. The developer considers wrapping every tool in a stopwatch and an error counter.

Those numbers already exist in the Console session viewer for Claude Managed Agents (Console sidebar, **Managed Agents**, **Sessions**; Developers and Admins only). Pressing `d` toggles the Inspector side panel. Its **Tools** tab lists every configured tool with call counts, failures and median duration, and it can jump to any call. A calendar tool with many failures or a long median duration stands out there.

For the underlying data, the **Events** tab shows raw events in server order, with JSON for each event. It also has a **Deltas** view for messages that streamed while the page was open, so to use that view he keeps the page open during a test booking.